Couples using a wedding-planning app see a spinner when its agent pauses while booking vendors. The app's developer wants to show "needs your OK" only when the agent is truly blocked on someone, and to know exactly which step is being held.

The answer is in the `session.status_idle` event of Claude Managed Agents (beta), which marks a session going idle. Two fields under `stop_reason` matter:

```json
{
  "stop_reason": {
    "type": "requires_action",
    "event_ids": ["<event id>"]
  }
}
```

When `stop_reason.type` is `requires_action`, the session is waiting on the developer's side. The `stop_reason.event_ids` field lists the events it is waiting on, which tells the app what has to be answered.

Sessions go idle for other reasons too, so the type needs checking each time. To fetch the event, list the session's events with `types` set to `session.status_idle`, `order` set to `desc`, and `limit` set to `1`.